**Someone told me a Lindy support agent closed every ticket for one company. True?**

Not quite. The figure in Anthropic's Lindy case study is over 70% of routine tickets. The company was a bootstrapped productivity tool that used Lindy, a platform for AI agents with Claude as its default model, to provide 24/7 first-line support. Its human support team stayed involved. With the AI agent resolving most routine tickets, the team could focus on product feedback, customer success initiatives and sensitive situations that need human involvement.